A craft brewery's build job produces `taproom-helper.plugin`, with every file inside one folder called `taproom-helper/`. The developer is about to add a step that unpacks the bundle, lifts the files up a level and renames the result to `.zip` before publishing it to the company's Claude Enterprise organization.

That step is unnecessary. The Plugins API, which is available to Claude Enterprise organizations only, treats a ZIP file as an archive when its name ends in either `.zip` or `.plugin`, and one top-level folder around the contents is allowed. The alternative form skips archiving and sends a set of individual files. An upload is one form or the other.

Both forms work for a new plugin (`POST /v1/organizations/plugins`) and for a new version (`POST /v1/organizations/plugins/{plugin_id}/versions`), using an Enterprise Admin API key with the `write:plugins` scope.